**The `.claude/command-initialized` marker file**

`.claude/command-initialized` is the marker file that the onboarding example in the command-development skill's marketplace-considerations reference (plugin-dev plugin) uses to recognize a first run of a Claude Code slash command:

```markdown
---
description: Command with onboarding
allowed-tools: Read, Write
---

if [ ! -f ".claude/command-initialized" ]; then
```

If the file does not exist, the template welcomes the user, explains what the command does and gives a quick start covering basic usage, a `help` argument and an `examples` argument. It adds setup notes, creates the marker and then goes on to handle the user's request.